# Decision guide: classifying a deployment's `paused_reason`

This guide covers the `anthropic_beta_deployment` data source in the Anthropic Terraform provider, which is in public beta. A deployment is a configured instance of a Claude Managed Agents agent, and the read-only `paused_reason` attribute says why it is paused.

**Is `paused_reason` null?** A null value means that `status` is not `paused`, because the attribute is non-null exactly when `status` is `paused`. An archived deployment reports `active` with `archived_at` set, so its `paused_reason` is null as well.

**Is the reason `manual` or `error`?** These are the two nested variants of `paused_reason`. For `error`, continue to `paused_reason.error.error` and sort the variant by its name.

**Does the name end in `_archived_error`?** Five variants do, covering the agent, environment, memory store, vault and workspace:

- `agent_archived_error`
- `environment_archived_error`
- `memory_store_archived_error`
- `vault_archived_error`
- `workspace_archived_error`

**Does the name end in `_not_found_error`?** Another five do, covering the environment, file, session resource, skill and vault:

- `environment_not_found_error`
- `file_not_found_error`
- `session_resource_not_found_error`
- `skill_not_found_error`
- `vault_not_found_error`

**Does neither ending match?** The variant is then one of the remaining four:

- `mcp_egress_blocked_error`
- `organization_disabled_error`
- `self_hosted_resources_unsupported_error`
- `unknown_error`

Checking the whole name matters for environments and vaults, since each has both an "archived" and a "not found" variant. The prefix `vault_`, for instance, begins both `vault_archived_error` and `vault_not_found_error`.